**Decision guide: weighing the caching ideas in MCP's SEP-1577**

SEP-1577 (Sampling With Tools, created 2025-09-30) added tool calling to Model Context Protocol (MCP) sampling, the feature that lets a server request a model response from the client. It did not add caching. It identified two cache friendliness updates as out-of-scope follow-ups: making sampling cache-aware, and adding an `allowed_tools` feature that turns tools on or off without breaking context caching. The options below are ideas the SEP floated, and the current specification decides what is actually required.

**Guidelines only.** The first option was implicit caching guidelines, phrased as SHOULDs.

**Explicit control.** The second was explicit cache points with TTL (time-to-live) semantics, as in the Claude API, including its beta behaviour for longer caching. This is easy for at least one implementor, Anthropic. Its weakness is that approval is unlikely if others find it hard to implement.

**Simplicity for users.** The third was a whole-prompt or prompt-prefix cache with an explicit key, as in the OpenAI API. Users would not need to think about where the shared prefix stops, and updating the cache is implicitly supported, maybe even as a subtree. The cost is that it is possibly harder to implement and less efficient in storage.

**Tools that change during a conversation.** This concern belongs to the second update. The SEP considered merging `allowed_tools` under the tool choice field, similar to what OpenAI did, and sketched this shape:

```typescript
interface ToolChoice {
  mode?: "auto" | "required";
  allowed_tools?: string[]
}
```

The sketch differs from the `ToolChoice` that SEP-1577 defined, whose only active field is `mode`, with the values `"auto"`, `"required"` and `"none"`.